**"Building agents with Agent Skills": the closing argument**

"Building agents with Agent Skills," an Anthropic article dated January 22, 2026, said the company was converging on an architecture for general agents, with skills providing a paradigm for shipping and sharing new capabilities. Skills are folders of files that package domain expertise for agents to apply. Anthropic argued that the real value emerges from a knowledge base built collectively, through "capturing expertise, transferring it across teams, and making every agent more capable than the last."